A student starting a C++ bot for the Zoom Video SDK for Linux has source files and the SDK library but no idea what the compiler and linker need.

The Zoom plugin's video-sdk/linux skill supplies a CMakeLists.txt template. It sets the minimum CMake version to 3.10 and the language standard to C++14. It locates glib-2.0 through PkgConfig, and it links the executable against five things: `videosdk`, the GLib libraries, `pthread`, `z` and `lzma`. The relevant lines are:

```cmake
cmake_minimum_required(VERSION 3.10)
project(ZoomVideoSDKBot)

set(CMAKE_CXX_STANDARD 14)

find_package(PkgConfig REQUIRED)
pkg_check_modules(GLIB REQUIRED glib-2.0)

link_directories(${CMAKE_SOURCE_DIR}/src/lib/zoom_video_sdk)

target_link_libraries(${PROJECT_NAME}
    videosdk
    ${GLIB_LIBRARIES}
    pthread
    z
    lzma
)
```

The full template also adds `${CMAKE_SOURCE_DIR}/src/include` and `${GLIB_INCLUDE_DIRS}` as include directories and declares the executable's source files with `add_executable`.